Small businesses searching for a lawyer can get direction from local law school clinics and, if they are in the US, from SCORE mentors, while individuals can turn to legal aid organizations that cover many practice areas. Users of Anthropic's product-legal plugin hear these suggestions during setup when they identify as non-lawyers without regular attorney access. The suggestions are part of the plugin's `cold-start-interview` skill in the anthropics/claude-for-legal GitHub repository.